**Q: Hit `Prompt is too long` in Claude Code. Tried `/compact`, got `Not enough messages to compact.` Now what?**

Normally you have two ways out of `Prompt is too long`: `/compact` summarizes earlier turns to free space, and `/clear` starts a fresh conversation. The reply `Not enough messages to compact.` tells you the conversation is a single exchange, so no earlier turns exist to summarize. The space is being used by your one prompt plus what Claude Code sends with every request.

Run `/clear`, then resend with less pasted text or smaller attachments. You can also shrink the fixed part of the request by reducing tool definitions (for example, disabling unused MCP servers with `/mcp disable <name>`) and trimming large `CLAUDE.md` memory files.